The tool error-handling guidance in the 2025-06-18 Model Context Protocol (MCP) specification was ambiguous, according to SEP-1303 (created 2025-08-05). It said "Invalid arguments" should be treated as a Protocol Error, which the MCP client catches, while "Invalid input data" should be treated as a Tool Execution Error, which is forwarded to the model. The proposal found that this overlap produced inconsistent implementations in which valuable error feedback was lost.